The morning briefing is one of three Claude Cowork workflows demoed by Austin Lau in Anthropic's on-demand webinar "How Anthropic's marketing team uses Claude Cowork". It is a scheduled workflow that pulls from Slack, Gmail, and the user's ad platforms overnight. According to Anthropic's description of the webinar, the result is that the day's priorities are waiting when the user sits down to work.